**Our dashboard marks a session healthy when it idles with `requires_action`, since that only means it wants input. A colleague says that can mask a failure. Who's right?**

Your colleague. In Claude Managed Agents with async tools (beta), if a turn stops while a call waits on you, the idle event has `requires_action` in place of the stop's own reason. For any stop other than the budget, that reason never shows up on a later idle event either, so waiting for `retries_exhausted` won't reveal it. A subagent's thread doesn't terminate in this case, and the agent can continue once you answer or send a message. The budget is different, because `budget_reached` follows when no script is open.